**Code review question: a teammate's script swaps the vendor key in our Claude API telemetry destination's headers and authenticates with an API key. Approve?**

Ask for a change first. A telemetry destination holds the OTLP endpoint and the headers that the Claude API sends with your spans. For changes to a destination, the API always refuses a Console Admin API key, and by default it refuses other API keys as well.

When the key is refused, the update doesn't happen and the destination holds on to the old header credentials. Deliveries then fail once your observability platform revokes those credentials.

Have the rotation script authenticate with an `org:admin` token for a service account that has the admin role.